# Decision guide: acting on the status from `wait_for_idle`

In the Managed Agents MCP server (TypeScript) quickstart from anthropics/claude-quickstarts, `wait_for_idle` is the tool that blocks while a backend Claude Managed Agent works and then returns a `status` and a `reply`. Only one status means that the agent finished.

| `status` | Meaning |
|---|---|
| `idle` | The agent ended its turn. |
| `timeout` | The agent is still running. |
| `requires_action` | It is parked on a tool approval or a custom tool result that this server has no way to supply. |
| `retries_exhausted` | It gave up. |
| `budget_reached` | It hit its cap. |
| `refusal` | Its response was refused, for example by a safety classifier. |
| `terminated` | The session is gone. |

**When the status is `idle`,** the turn is complete. The quickstart's relay-mode Project instructions have the frontend Claude, the one chatting with the user, return the `reply` verbatim.

**When it is `timeout`,** those instructions have the frontend tell the user that the agent is still running and offer to keep waiting. The result comes with `last_event_id`, so the tool can be called again.

**For the other five,** the frontend should say that the turn stopped early and give the status. In each of them, `reply` may hold only a half-finished preamble.

**When turns run for minutes,** as with a big repo clone or many tool calls, two deadlines compete. The tool's own timer drops the stream at `timeout_sec` even if the session emits nothing, but the MCP client may time out the tool call first. Choose between two mitigations:

1. Pass a smaller `timeout_sec` and loop on `status: "timeout"`.
2. Have Claude poll `get_session` together with `list_events(after_id=...)`.